**Design note: failure handling in a plugin release pipeline**

**Context.** The pipeline publishes to a Claude Enterprise organization through the Plugins API. It uploads a version with `POST /v1/organizations/plugins/{plugin_id}/versions`, then changes the version that members are served with `POST /v1/organizations/plugins/{plugin_id}`. The organization encrypts plugin versions with a customer-managed encryption key.

**Credential.** The pipeline authenticates with an Enterprise Admin API key. This is a scoped key that the organization's primary owner creates, so the request for it goes to that person. Both steps are `POST` calls, which accept the `write:plugins` scope.

**Decision.** A `400` is not always a fault in the upload. While the encryption key is unavailable, plugin creates, version creates, served-version changes, and archive downloads return `400` with `cmek_key_disabled` or `cmek_key_network_blocked`. Both pipeline steps are on that list. The same requests can also return `503` during the outage. This Python helper separates the cases:

```python
CMEK_CODES = {"cmek_key_disabled", "cmek_key_network_blocked"}

def classify(status, error_code):
    if status == 400 and error_code in CMEK_CODES:
        return "pause release: encryption key unavailable"
    if status == 503 and error_code == "registration_pending":
        return "files stored, skills not yet available to members"
    if status == 503:
        return "check the encryption key before blaming the build"
    return "handle by error code, or by status if unrecognized"
```

**Rationale.** The two `cmek_` codes report the state of the key, so rebuilding the plugin is the wrong response. Restoring the key clears these errors, and the paused release can then run again. The final branch exists because new error codes might be added, and an unrecognized code is treated the way its status is treated.